**Where's the Account ID for my Zoom Team Chat app? The client secret too.**

Both are under App Credentials → Development in your Zoom app's settings. The Team Chat setup guide in the Zoom plugin from Anthropic's `knowledge-work-plugins` repository places three values there: the Client ID, the Client Secret and the Account ID. To see the Client Secret, click "View". If you're building with the Chatbot API you will need all three of these values, whereas the Team Chat API for user-level messaging requires just the Client ID and Client Secret from that page.